An intern at a healthcare investment fund has a long, unsorted list of drugs that might compete with a candidate the fund is studying. It mixes drugs on the same target, treatments doctors already prescribe, and programs that were abandoned. He needs labels for them.

The asset-comps skill in Anthropic's anthropics/life-sciences repository gives every competitor one of six categories during its enumeration phase, the phase that lists competitors:

```
same_target
target_specific_soc
baseline_soc
adjacent_mechanism
other_pipeline
withdrawn_failed
```

SOC stands for standard of care. Target-specific SOC means marketed competitors with the same mechanism as the candidate. Baseline SOC means treatments the candidate would be added to or used after, along with approved drugs now little used. The abandoned programs on the intern's list belong under `withdrawn_failed`, which covers withdrawn, discontinued or failed programs.